Git serves as a state-tracking tool in long Claude agent tasks. It offers two things: a log of what has been done, and checkpoints that can be restored. Claude's latest models, in Anthropic's guidance for current models including Claude 4.6 and later, perform especially well when using git to track state across multiple sessions.